**Q: Claude Desktop 18.57950.1 and SSH hosts: what had to be staged on our mirror?**

Two things had to be staged. Claude Desktop v18.57950.1 (2026-12-08) bundled Claude Code 2.1.337, and SSH hosts needed both Claude Code 2.1.337 and the SSH helper version that begins with b64ef881a84f (in full, b64ef881a84fdc08c3d2de36e2d39269e388a0bd).

Administrators who install these on SSH hosts themselves, or serve them from their own mirror, had to add both before computers updated. Until they did, updated computers might not start or reach SSH sessions on those hosts. Version 18.57950.0, which some computers got first, used the same Claude Code and SSH helper versions. One day later, v18.57950.2 (2026-12-09) required Claude Code 2.1.341 with the same helper.